**Q: New to this. In the Model Context Protocol, Claude is the server and apps like Notion are the clients that call it, right?**

It's the other way around. The Model Context Protocol (MCP) works through a two-sided approach. AI agents and chatbots like Claude create MCP Clients, which is the side that connects out to applications. Applications like Notion, Canva or Figma make their tools and data available through MCP Servers. Claude therefore sits on the client side and Notion on the server side. Neither role is reserved for particular companies: because MCP is open-source, anyone can build an MCP Server or an MCP Client.